**Missing Claude Code features on a third-party provider**

Someone running Claude Code through Microsoft Foundry, Amazon Bedrock, Google Cloud's Agent Platform, or Claude Platform on AWS may find flag-gated features absent, because such sessions don't fetch feature flags from Anthropic. Claude apps gateway sessions behave the same way, and so does any session the VS Code extension launches with VS Code's telemetry setting switched off. The third-party provider case has one exception: the fetch isn't skipped on that account when a host platform embedding Claude Code sets `CLAUDE_CODE_PROVIDER_MANAGED_BY_HOST`.